**Q: We already have an Anthropic telemetry destination running outside Terraform. How do I bring it under the Anthropic Terraform provider?**

Import it. The `anthropic_telemetry_destination` resource, which manages an OpenTelemetry destination, supports the `terraform import` command with the destination's ID. These IDs have the form `tdst_...`. The resource requires `endpoint_url` and `workspaces`, as in this example block:

```terraform
resource "anthropic_telemetry_destination" "example_telemetry_destination" {
  endpoint_url = "https://gateway.example.com"
  workspaces   = { all = {} }
}
```

The matching import command is:

```shell
terraform import anthropic_telemetry_destination.example_telemetry_destination '<destination_id>'
```

In both snippets, `example_telemetry_destination` is only the example resource name, so use the name from your own configuration. Replace `<destination_id>` with the ID of the existing destination.